In strip-and-retry, a client answers the Claude API 400 `Invalid signature in thinking block` by deleting the thinking block that the error names and all thinking blocks after it, then resending. Text and tool calls stay. Every thinking block must go if the history holds `role: "system"` messages or two same-role messages in a row. This is a one-time recovery, and history edits must stop afterward. The error affects Claude Opus 5.6, Sonnet 5.6, Fable 5.2 and Mythos 5.2 on every account, and Claude Opus 5.5, Sonnet 5.5, Haiku 5.5, Fable 5.1 and Mythos 5.1 under preserved thinking.